**Q: First day with the Claude API in Go. Do I have to paste my key into the code to try things on my laptop?**

No, and for local development you shouldn't hardcode it. Call the Anthropic Go SDK's constructor with no arguments:

```go
client := anthropic.NewClient()
```

A client created this way resolves its credentials from the environment. It can use any of these:

- the `ANTHROPIC_API_KEY` environment variable
- the `ANTHROPIC_AUTH_TOKEN` environment variable
- a profile created by running `ant auth login`

Set up one of the three and the line above is all the client initialization you need. This zero-argument form is the preferred one for local work, and it leaves your Go source free of any key.